During a brief restart of a webhook server, a Claude Managed Agents event may fail to get through and then show up again somewhere from 5 to 120 seconds later. The gap grows exponentially and includes jitter, so the exact moment cannot be predicted. Three attempts is the maximum for one event at one endpoint. No second try follows if the server's response causes Anthropic to auto-disable the endpoint, as a redirect does. The retry schedule behind this behavior is jittered exponential backoff.